Secrets-management controls owned by the organization are what secure the sensitive credentials of a Claude Enterprise MCP tunnel. They must cover the connect token, the setup token, and the TLS private keys. Anthropic does not take on this task. The organization has a related duty when something goes wrong: if it suspects a compromise, it notifies its Anthropic account team.